**Policy mod not applied on SSH hosts**

*Q: We install a policy mod through managed settings on every laptop. Does it follow users into their Claude Desktop SSH remote sessions?*

A: It doesn't. In a remote session the Claude Code engine runs on the host, and it doesn't read the Claude Code managed settings of the device. A policy mod that the device's settings install is therefore not copied to the host. Plugin hooks that Claude Desktop does copy will run there without the mod.

To get the same policy in remote sessions, install the policy mod through the managed settings of each host as well as on the devices.